# Worked Example: Can This Member Use the Connector?

Suppose an administrator working with the beta Claude organization API wants to know whether a particular member can use a particular Connector. The member holds two of the organization's RBAC Roles, called Role A and Role B in this example.

**Step 1: Check the organization role.** The only members whom RBAC Roles limit are those with the organization role `managed`. If the member has some other organization role, RBAC Roles place no limit on that member, and the grants of Role A and Role B do not settle the question. In this example the member is `managed`, so the roles matter.

**Step 2: Look up the grants.** The administrator calls List Connector RBAC Roles, placing the Connector's identifier in the path as `connector_id`:

```
GET /v1/organizations/connectors/{connector_id}/rbac_roles
```

This beta endpoint covers one Connector per call and lists what every RBAC Role in the organization grants for it. Its documented object, `BetaConnectorRBACRole`, is a pairing of one of the organization's RBAC Roles with whatever that role grants for the connector.

**Step 3: Compare the grants with the member's roles.** Assume Role A grants the connector and Role B does not. A `managed` member can use a connector when any RBAC Role they hold grants it, so the grant from Role A satisfies the RBAC condition even without one from Role B.

**Step 4: Account for the connector's settings.** The grant from Role A does not set aside the connector's `enabled` switch or its `tool_policies`, both of which still apply. The administrator has to consider those two settings alongside the role grants before reaching an answer about this member.